Life expectancy, healthy life expectancy (HALE), child mortality, population and fertility are among the Global Burden of Disease measures that a Claude user can request in conversation. So are deaths, DALYs, YLLs and YLDs, exposure to risk factors along with the attributable burden, and detailed data on injuries, impairments and pathogens. For comparisons by development, the Socio-demographic Index (SDI) supplies context. All of these queries run through IHME GBD, a Claude marketplace connector for the Institute for Health Metrics and Evaluation's study.